**"The model will just refuse": is that an acceptable answer in a design review?**

*My agent triages helpdesk tickets and can also modify orders. A reviewer asked what happens if a ticket contains hidden commands. Can I say Claude ignores them?*

That answer won't hold. The attack is prompt injection: instructions hidden in content the agent reads, which steer it. Claude is inherently resilient to it, but model behavior is not a security control, whichever supported model you run in Claude Managed Agents (beta), for example `claude-opus-5-5` or `claude-sonnet-5-5`.

Show the reviewer what contains a successful attempt, such as a ticket that says to cancel every open order:

- the smallest tool set,
- untrusted input kept away from powerful tools,
- approvals for risky actions.

These controls lower the risk without removing it.